Time saved and output increased are the measures Anthropic proposes for AI productivity gains, to be tracked together with hard savings from reduced headcount needs, vendor costs or operational expenses. Those items make up the financial impact of AI, which is only part of the value an organization should capture. They belong to the return-on-investment (ROI) framework in Anthropic's Enterprise AI Transformation Guide, a framework designed to look past simple cost savings.